**What a group-wide signal reaches on a Claude Code runner**

A signal aimed at a Claude Code self-hosted runner's process group, whether from `kill -- -<pid>`, shell job control or a group-wide watchdog, hits the runner and a subprocess running under a `checkout` hook. That subprocess is left in the group deliberately. Two things escape the signal because each has a separate POSIX process group: the Claude session child and a running `post-session` lifecycle hook. This holds for runners in self-hosted environments, which Team and Enterprise plans can use in public beta to run Claude Code cloud sessions inside their network.